**I ran `--print-handoff` on the MCP Inspector CLI and opened the link it gave me, but the web client rejected it. What did I miss, and what are those other fields?**

Check the API token first. The shell where you run the command must export the same `MCP_INSPECTOR_API_TOKEN` value that the running web Inspector uses. Without it, the `deepLink` carries no `autoConnect` token and the web client rejects the link.

```bash
mcp-inspector --cli --server-url https://api.example/mcp --print-handoff
```

The flag prints a JSON block for `--server-url` and exits. The block has four fields: `deepLink`, `portForwardCmd`, `oauthStatePath` and `apiToken`. Together they are everything a remote script needs to drive the browser side of the login. A valid `deepLink` takes the browser straight to a connected Inspector.